To bring projects from the standalone Claude Science app into Claude, go to claude.ai/move-claude-science; no prior download is required. Personal copies are a separate matter. If you want older versions of files, or adding your work isn't possible for you, the app's download options cover that, but only while you still have access to the app. Skills and Specialists stay behind for organizations with HIPAA compliance enabled, so members there should save them by downloading or copying.